**A tab left over from a failed browser call (Claude Messages API)**

Suppose a browser toolset call opens a tab and then fails. When the caller builds the next result for the Claude Messages API, it lists that tab in the `tabs` array of the `browser_state` block, alongside every other open tab, and adds nothing about it to `state_changes`. The opening is not reported late, so no deferred `tab_opened` entry is sent. Here `t9` was opened during the earlier failed call:

```json
{
  "type": "browser_state",
  "tabs": [
    {"tab_id": "t1", "title": "Search", "url": "https://example.com", "active": true},
    {"tab_id": "t9", "title": "Form", "url": "https://example.com/form"}
  ]
}
```